Before a quarterly review, Kenji, a finance analyst at a holding company, needs usage and billing figures from the Zoom sub accounts of its subsidiaries. He asks the integrations team which permission gives a view of those numbers.

Their answer is `report:master`, described as "View sub account's report data". It belongs to Zoom's classic OAuth scopes, or named app permissions, listed in `classic-scopes.md` in the Zoom plugin of Anthropic's `knowledge-work-plugins` repository.

For Kenji's figures, the associated APIs cover daily usage, cloud recording usage, telephone, billing and billing invoice reports. The scope also lists meeting reports, including detail, participant, poll, Q&A, survey and activities reports, and webinar detail, participant, poll and Q&A reports. The remaining APIs return operation logs, remote support, sign-in/sign-out activity, upcoming events, active or inactive host reports, and the history meeting and webinar list.